**`budget_tokens`: removed or deprecated, by Claude model**

`budget_tokens` is the field of the `thinking` object that sets a thinking budget in a Claude Messages API request. It has been removed on Fable / Mythos 5, 5.1 and 5.2, on Opus 4.7 and later, and on Sonnet 5 and later, and sending it to any of these models returns a 400 error. On Opus 4.6 and Sonnet 4.6 the field is deprecated rather than removed. All of these models should use adaptive thinking, `"thinking": {"type": "adaptive"}`.